Writing a runbook for the on-call rotation, a site reliability engineer at an online auction house needs the steps for hooking Claude up to the bidding-history MCP server, in sequence.

With programmatic access, the Anthropic Helm chart for MCP tunnels on Claude Platform (research preview, access by request) installs in this order. First, register the cluster's OIDC issuer and create a Workload Identity Federation rule. Second, fetch the chart's default values:

```bash
helm show values \
  oci://us-docker.pkg.dev/anthropic-public-registry/charts/mcp-tunnel \
  --version 2.1.0 > values.yaml
```

Third, edit `values.yaml` to configure tunnel attachment and the routes to each MCP server. Fourth, render the chart and review the manifests according to the organization's vetting practices. The install itself comes only after that review.